Claude Design, Claude's feature for creating visual work by chat, is usable in the Claude app for iOS and Android. A user asks for a design in any conversation and checks back later for the result. The finished design can be viewed full screen in the Artifacts tab, and it can be edited in the app as well. One task is not handled on mobile: sharing settings are changed in Claude on web or desktop.